**Right now I stitch together Claude usage exports from each organization by hand. Is there a parent-wide option, and do we qualify?**

There is: a `read:analytics` key at the parent organization level, which reports usage and cost across the parent organization. You qualify only if both of these are true:

- The parent organization has Centralized Management.
- At least one organization under it is on the Claude Enterprise plan.

If so, a parent organization owner or admin opens the API keys page of admin.claude.com (https://admin.claude.com/api-keys, under **Identity and access**), clicks **Create key**, names the key, and selects the `read:analytics` scope. Without Centralized Management, a parent-level `read:analytics` key isn't available.